Work is sometimes left over when claude-opus-5-6 has used up its token allowance and ended the turn. Resuming takes an ordinary user message without tool results, such as:

```json
{ "role": "user", "content": "Continue." }
```

The Claude API treats this as the beginning of another turn and grants a fresh budget. Earlier conversation is not free, however: today it is still counted by the countdown while it stays in the context. This is how follow-ups behave with task budgets, the beta feature behind `task-budgets-2026-03-13`.